Many Claude Compliance API scope errors are fixed by creating a new Compliance Access Key, but one kind of organization is unable to create that key type. Its route to the Activity Feed is a Console Admin API key (`sk-ant-admin01-...`) made at a time when the Compliance API was enabled. The restriction applies to a Claude Console organization without a parent organization, which is called a standalone organization.